The S2S token request in the Zoom plugin's OAuth 5-Minute Preflight Runbook is a POST to `https://zoom.us/oauth/token`. S2S is the flow the runbook assigns to backend automation on your own account. The `Authorization: Basic` header holds the client ID and client secret joined by a colon and base64-encoded, and the form-urlencoded body names the grant type and account ID.

```bash
curl -X POST "https://zoom.us/oauth/token" \
  -H "Authorization: Basic $(printf '%s:%s' "$ZOOM_CLIENT_ID" "$ZOOM_CLIENT_SECRET" | base64)" \
  -H "Content-Type: application/x-www-form-urlencoded" \
  -d "grant_type=account_credentials&account_id=$ZOOM_ACCOUNT_ID"
```